**Q: I run Claude Code in `dontAsk` mode, and my first attempt to send a file to a connector just failed. I thought permissive modes skipped all prompts?**

This one isn't skipped. With file transfers (beta), Claude Code asks for permission before the first file goes from your computer to each claude.ai connector, and it asks even in auto or `bypassPermissions` mode. Google Drive, Gmail and Microsoft 365 are the exceptions to this first-transfer prompt.

In `dontAsk` mode, that first transfer fails. Switch to a different permission mode and approve the transfer there.